Which settings are in force for each organization, and who holds which role? A Claude Enterprise customer can answer both questions programmatically, and can also list the linked organizations under its parent organization, their members, and directory groups. The credential is a Compliance Access Key carrying the relevant scope, and the service that returns this organization data and effective settings is the Claude Compliance API.